The `close` subcommand of the `matter-workspace` skill in Anthropic's litigation-legal plugin archives a matter and never deletes it:

```
/litigation-legal:matter-workspace close <slug>
```

The skill directs Claude to move the folder `matters/<slug>/` to `matters/_archived/<slug>/` and to log the close date in the matter's `history.md`. As the skill puts it, "Archiving is not deletion", and closed matters stay readable for retention and conflicts purposes.